Before writing a Claude API call in Java, check whether the feature is in beta, because that status picks the client method. Connecting to an MCP server through the MCP connector is a beta feature, so the request goes to `client.beta().messages()`. Five other tool features are non-beta: web search, tool search, programmatic tool calling, strict tool use and the memory tool. Requests for those go to `client.messages()` in the Anthropic Java SDK. Each path has its own `MessageCreateParams` class, and the imported one must belong to the path in use.